After moving his project folders around, a game-tools developer finds that his TypeScript build helper no longer starts its agent. The helper uses the Claude Agent SDK, which launches the Claude Code CLI (its command-line program), and the error reads:

```
Claude Code executable at <path> exists but failed to launch
```

In the TypeScript SDK this message has two meanings. Either the script at the configured path can't run, or the directory set in the `cwd` option doesn't exist. Since he renamed folders, he checks the `cwd` directory as well as the script.

A sibling message, `Claude Code native binary at <path> exists but failed to launch`, covers a binary that can't run or a missing `cwd` directory. Any launch failure outside those two "exists but failed to launch" cases appears as `Failed to spawn Claude Code process: <detail>`.